# Welcome note for a new engineer on the authentication team

Hi Tomasz,

Your first ticket adds a Claude option to our login page, so here is the background.

Claude Platform OAuth gives an application two reasons to show a Claude button. One is signing in with Claude, and the other is Linked billing. For each button, Anthropic publishes the wording, the HTML, the CSS, the colors, the sizes and the logo. Your ticket covers sign-in only.

**Placement.** Our login page already offers several ways in. The Claude button sits beside those options. How we may use the Claude name and logo on it is set out in the Linked Identity Terms at https://www.anthropic.com/legal/linked-identity-terms, so read them before you open a pull request.

**Label.** We can pick any of six phrases: "Sign in with Claude", "Sign up with Claude", "Continue with Claude", "Log in with Claude", "Link your Claude account" or "Link your Claude identity". The first four finish with "with Claude", and the last two open with "Link your Claude". Our page says "Log in" everywhere else, so I would take "Log in with Claude".

**Target.** Anthropic's sample has `href="/auth/claude"`. That value is an example of a route on our own back end, the one that starts the sign-in. Put our real path there.

**Status.** Claude Platform OAuth is a Beta Service, which means prerelease software. Endpoints, parameters and behavior can change while the beta runs, and it might not be suitable for production use. We receive it under our agreement with Anthropic, such as the Commercial Terms of Service, and under the Service Specific Terms.

Good luck,
Ines